Keeping a warm prompt cache and the reasoning built up so far depends on letting one Claude model finish the conversation it started. A different model brought in halfway begins with a cold cache. If it is also unable to read its predecessor's thinking blocks, it carries on with none of that earlier reasoning. The second loss applies only when the blocks are unreadable to the new model, while the cache loss comes with the switch itself. These two effects are the model-switch costs, and they place model changes between conversations.